An author who wants to know how a Claude Cookbooks notebook should be laid out has a four-part plan to follow: begin with an Introduction, move to Prerequisites & Setup, teach through Core Cookbook Sections, and finish with a Conclusion. That plan comes from the cookbook-audit skill's style guide, which is stored in the anthropics/claude-cookbooks repository on GitHub at the path `.claude/skills/cookbook-audit/style_guide.md`.